Thermostat questions reach a smart-home dashboard written in Ruby: a room number is always given, and a temperature scale only sometimes. The developer has crammed field descriptions and lookup logic into one long method and wants a cleaner way to expose it to Claude.

The Ruby SDK's tool runner (beta), which executes tools when Claude calls them, splits a tool across two classes. An `Anthropic::BaseModel` subclass describes the input with `required` and `optional` fields, and `Anthropic::InputSchema::EnumOf` restricts a field to listed values. An `Anthropic::BaseTool` subclass provides `doc` for the description, `input_schema` for the input class and `call(input)` for the work.

```ruby
class RoomTemperatureInput < Anthropic::BaseModel
  required :room, Integer, doc: "Room number"
  optional :unit, Anthropic::InputSchema::EnumOf["celsius", "fahrenheit"],
           doc: "Temperature unit"
end

class RoomTemperature < Anthropic::BaseTool
  doc "Read the temperature of a room"
  input_schema RoomTemperatureInput

  def call(input)
    JSON.generate({room: input.room, temperature: "20°C"})
  end
end
```

The SDK converts these declarations to JSON schema automatically.